`source` tells where a workspace rate limit value in the Claude Rate Limits API came from. In the default response of `/v1/organizations/workspaces/{workspace_id}/rate_limits`, which contains overrides only, it is `{"type": "workspace"}` on every limiter. It is one of four fields on the limiter, next to `type`, `value` and `org_limit`, as this item from Anthropic's example shows:

```json
{
  "type": "requests_per_minute",
  "value": 1000,
  "org_limit": 4000,
  "source": { "type": "workspace" }
}
```